**Q: I want to expose one server called `wiki` through our Claude Enterprise MCP tunnel (Docker Compose). Do I keep the sample routes and add mine below them?**

Replace them. `docs` and `search` in the reference configs are only examples. The stack needs at least one route, so `wiki` alone is enough, and it has to be listed twice.

In `config/mcp-proxy.yaml`, it goes under `routes` with its internal URL:

```yaml
routes:
  wiki: http://wiki-mcp.example.corp:8080
```

In `config/tunnel-client.yaml`, it goes under `servers` by name:

```yaml
servers:
  - name: wiki
```

If this deployment is another install of a tunnel that already exists, don't choose new routes. Use the same ones as the existing install.